**Q: First time writing a skill for the Zoom plugin. What should the top of the file look like?**

In the contribution guide for the Zoom plugin in anthropics/knowledge-work-plugins, a skill's `SKILL.md` file opens with YAML frontmatter, the metadata block between two `---` lines. It holds a `name` and a `description`. The description runs 1-3 sentences and includes when to use the skill. A title heading comes next, followed by content that follows the template in `PLAN.md`. The guide shows this structure:

```markdown
---
name: skill-name
description: |
  Brief description (1-3 sentences).
  Include when to use this skill.
---

# Skill Title

[Content following the template in PLAN.md]
```